AcmeBot's opening sentence, in Anthropic's role prompting example of an enterprise chatbot built on Claude, packs three identifying facts into the start of the system prompt. The name is AcmeBot, the company is AcmeTechCo, and the description is "the enterprise-grade AI assistant". Directly after that sentence, the words "Your role:" introduce a bulleted list.

```text
You are AcmeBot, the enterprise-grade AI assistant for AcmeTechCo. Your role:
    - Analyze technical documents (TDDs, PRDs, RFCs)
```